**Q: My PowerPoint template already has some slides in it. What is a skill from ppt-template-creator supposed to do with those?**

Remove them before building anything. The ppt-template-creator skill in Anthropic's anthropics/financial-services repository has a "Delete slides first" rule: the skills it generates should always clear the template's existing slides before adding new ones. Its SKILL.md template shows the python-pptx code, which opens the bundled template, deletes every slide, and then adds slides from layouts. `LAYOUT_IDX` is the index of the layout you want:

```python
from pptx import Presentation

prs = Presentation("path/to/skill/assets/template.pptx")

# DELETE all existing slides first
while len(prs.slides) > 0:
    rId = prs.slides._sldIdLst[0].rId
    prs.part.drop_rel(rId)
    del prs.slides._sldIdLst[0]

# Add slides from layouts
slide = prs.slides.add_slide(prs.slide_layouts[LAYOUT_IDX])
```